**Q: I've been avoiding `/doctor` in the Databricks plugin for Claude because I figure it will start changing my profiles to fix things. Will it?**

It won't. `/doctor` is a read-only Databricks health check. Run on its own, it checks the CLI, your profiles and whether your authentication is valid, the last via one API call:

```
/doctor
```

Passing `full` widens the check so that it also covers compute and recent job failures:

```
/doctor full
```

For actually configuring Databricks CLI authentication, the Databricks plugin has a separate command, `/setup`. The role of `/doctor` is to inspect the state of things without modifying them.